In-Client OAuth is the authorization flow that the Zoom plugin's `zoom-apps-sdk` skill prefers over web OAuth for user experience in Zoom Apps. It runs through the Zoom Apps SDK method `zoomSdk.authorize()`, which keeps the user in Zoom with no browser redirect. The web redirect is only needed for the initial install from the Zoom Marketplace. The skill also says to always implement PKCE, which uses a `code_verifier` and a `code_challenge`.